A freelance translator had a habit for conversations he wanted to revisit. After skimming Claude's reply on a tricky contract clause, he flagged the chat so it looked unopened, which reminded him to come back after lunch. One morning, after Claude Desktop updated, he could no longer find the command.

The command is missing by design. Claude Desktop v1.46388.1, released 2026-09-04, removed the "Mark as unread" action for chats. The removal was listed among the release's general changes, apart from the entries specific to Code, Cowork, or third-party deployments. Since that release took the action out, he needs to keep track of the chats he plans to revisit by some other means, such as a note of his own.